**Case study: fees in the telecom and entertainment examples**

Two of the four vertical examples in Claude for commerce, the open-source blueprint for shopping and merchant agents on Claude, deal explicitly with fees. All four (retail, travel, telecom, and entertainment) consist of a customer storefront and a merchant portal running over fictional data, so fee handling can be studied from both sides.

**Telecom.** The storefront gives customers account context, a plan matrix, and fee disclosures that are authored by the server. In the merchant portal, operators see the plan mix. A price move there states the lines it affects, and regulated fees are protected.

**Entertainment.** Fee disclosures in this storefront are all-in. Customers also get timed holds, waitlists, transfers, and a venue map. The portal offers event pacing, hold releases that add real capacity, and price moves that preserve fees.

| | Storefront disclosure | Fees in the merchant portal |
| --- | --- | --- |
| Telecom | Server-authored | Regulated fees protected |
| Entertainment | All-in | Fee-preserving price moves |

**The write path beneath a price move.** The merchant agent never changes a price directly. A price change, like a listing update, inventory action, promotion, or campaign, is proposed as a staged change. The server generates its ID, and the operator sees it as a preview card.

Guardrails are evaluated when the change is staged and a second time when it is applied. They include maximum price move, promotion depth, restock size, campaign budget, and protected fields. Between those two checks, a person must approve the change outside the conversation, because an approval written in chat has no effect.